Ngozi leads a small product team at a logistics company whose cloud spending already runs through Google Cloud. Her finance lead wants Claude usage on that same bill, and her engineers need batch jobs and file uploads as well as chat calls.

The Anthropic Python SDK has a client for this arrangement: `AnthropicGoogleCloud`, which provides Claude Models on Google Cloud (Anthropic managed). It serves the full Anthropic API through Google Cloud, covering Messages, Models, Batches, Files, Admin and every beta surface. Requests authenticate with Google Cloud IAM credentials, and billing flows through Google Cloud Marketplace.

Her engineers install the optional Google auth dependency and create the client:

```bash
pip install "anthropic[google_cloud]"
```

```python
from anthropic import AnthropicGoogleCloud

client = AnthropicGoogleCloud(
    project="your-gcp-project",
    location="us-central1",
    workspace_id="wrkspc_...",
)
```